To archive a credential kept in a vault, a developer working with the beta Claude API sends a `POST` request to that credential's own path with `/archive` added at the end. The path names the vault first and the credential second, which gives `/v1/vaults/{vault_id}/credentials/{credential_id}/archive`. This operation is called Archive a Credential. On `api.anthropic.com`, with both IDs held in shell variables, the full URL looks like this:

```
https://api.anthropic.com/v1/vaults/$VAULT_ID/credentials/$CREDENTIAL_ID/archive
```